**I'd love to hand Claude a chore in some Mac app, but I've got my own work to get through at the same time. Am I right that there's now a way for it to do its thing without me having to stop?**

Yes, that's what Background mode for computer use does. With it on, Claude clicks, types, and opens apps on your Mac while you keep working in another window. You can stay in your own document or browser while Claude operates a different app behind it. Anthropic released Background mode as a beta on September 2, 2026, for Pro and Max plans, and it runs in Claude Cowork and Claude Code.